An Enterprise admin may finish setting up Claude Science (beta) in Claude and find that no connectors were added and no plugins are on. Plugins stay off until groups are added, either at the end of set-up or later by selecting **Set access** beside each set of plugins in **Organization settings > Claude Science**. The cause is an option that comes preselected for organizations that limited the standalone app by role: **Only certain groups**.